New clones of the session's Git repositories are all that a self-hosted Claude Managed Agents session receives when it continues after losing its volume on Docker Compose. The volume is the session's `/workspace` storage. Once the stack has removed it, for example 7 days after the last turn of an idle session with no tool call waiting, none of the other files return.